A shell command that a Claude Code session runs in the background no longer had to end with the session's process as of v2.1.196. It survived a stop, a restart, or an update of that process, on Windows as well as other platforms. The change was part of agent view, the research-preview feature for background sessions. Anyone who does not want this handoff can switch it off by setting `CLAUDE_CODE_DISABLE_BG_EXIT_HANDOFF=1`.